The Source clocks table sits in the time configuration report of the `onboarding` skill in the Claude for Manufacturing plugin. It holds one row per data source, and each row carries its own timezone and zone-aware flag. Every export file (MES production, MES downtime, historian, quality, planning) gets a row, and so does every live connector (the ERP, a CMMS connector). The skill forbids merging sources into a shared "date-only" row, on the reasoning that a source without its own row is one whose clock nobody checked.